A process engineer wants to know whether a molding machine made parts as fast as it should have while it was running. The OEE reference in the Claude for Manufacturing daily-production-report skill measures this as performance:

```
Performance = (ideal cycle time × total count) / run time
```

Ideal cycle time comes from the routing's standard time for the operation. If the plant's routing standards are stale or absent, performance cannot be computed. Should the engineer see a result above 100%, the part ran faster than its standard. The reference says this usually means the standard is wrong rather than the machine being miraculous, and it has Claude report the value as a finding about the standard.